The Squarespace plugin for Claude lists two tools for orders on its Claude marketplace page:

```
squarespace_get_order
squarespace_query_orders
```

One name uses the verb get with the singular "order", and the other uses query with the plural "orders". The listing describes the order feature by saying that people already selling on Squarespace can see their latest orders in a Claude conversation.